Suppose your test suite or a verbose build keeps producing more output than Claude Code passes inline, so Claude receives a short preview and a file path each time. If you want Claude to read such logs directly, with no need to open the saved file, give it a larger inline allowance in `settings.json`:

```json
{ "bashOutputMaxChars": 100000 }
```

The setting is `bashOutputMaxChars`. It covers successful Bash and PowerShell commands, needs Claude Code v2.1.261 or later, and tops out at `128000` characters.